Keeping security logic isolated from the desktop client is one of three stated goals behind a layered design for macOS apps built on the Zoom Meeting SDK. The other two are making the ordering of controllers and delegates explicit and shrinking the blast radius of regressions that come with an upgrade. To reach them, the app is divided into an app shell for AppKit/Swift UI integration, a meeting coordinator, an SDK service/controller layer and a backend signing service. These reasons are listed under "Why this split" on the macOS architecture page of the partner-built Zoom plugin in the repository anthropics/knowledge-work-plugins.